Spinach AI, a Claude marketplace plugin that links Claude to a user's Spinach AI meeting history, is presented in its listing as a drafting aid as well as a way to look things up. The listing says users can draw on their meeting context in Claude to draft follow-up emails, project updates and strategy documents, and that they can do so without leaving the chat.